The slides that came back were accurate but dense. Wen manages outreach for a home solar installer, and Claude on Claude.ai had turned an engineer's article into LinkedIn carousel copy full of terms that homeowners would skip past. Wen started a list of every phrase to swap out.

That list is unnecessary. A follow-up prompt in the same conversation can change tone and complexity for a different audience, because Claude adapts writing style across technical, professional or general audiences without the user specifying every change. Wen only has to say who the readers are and what they want:

```
This carousel copy feels too technical for my audience. Rewrite it for everyday users who want main takeaways, not intricate details.
```

The same approach works for the company's other readers: after reviewing an output, Wen can ask for a professional or technical version instead.